**Worked example: Claude Code GitHub Actions on Google Cloud's Agent Platform**

A team that already uses Google Cloud wants the Claude Code GitHub Action in its repository `your-org/your-repo` to call Claude through Google Cloud's Agent Platform. The requirement is a project with the Agent Platform API enabled and access to Claude models.

The team works in a Google Cloud project dedicated to Claude Code. There it enables five APIs: IAM, Resource Manager, Service Account Credentials, Security Token Service, and Agent Platform. With those enabled, it requests model access in the same project.

Next comes the trust configuration, built with Workload Identity Federation. The team creates a Workload Identity Pool and adds a GitHub OpenID Connect (OIDC) provider whose issuer is `https://token.actions.githubusercontent.com`. An attribute condition limits the pool to `your-org/your-repo`.

The team then creates a dedicated service account and gives it a custom role that contains one permission, `aiplatform.endpoints.predict`. It allows the pool to impersonate this service account.

Two values go into the repository as secrets:

| Secret | Value |
| - | - |
| `GCP_WORKLOAD_IDENTITY_PROVIDER` | The provider's full resource name |
| `GCP_SERVICE_ACCOUNT` | The service account's email address |

Neither value is a long-lived cloud credential. When the workflow runs, it authenticates with the OIDC token that GitHub issues to it, and Google Cloud gives that run short-lived credentials.